An aquarium's signage tool, written in Go, has one function that displays Claude's tank descriptions live and another that collects them for storage. A reviewer notices that neither function ever releases what it opened, and asks where that cleanup should go.

For the Claude API Go SDK, the cleanup is `defer stream.Close()`, placed on the line directly after `client.Messages.NewStreaming` creates the stream. Both documented streaming patterns do this: the one that prints text as it arrives and the one that accumulates events into an `anthropic.Message`.

```go
stream := client.Messages.NewStreaming(ctx, params)
defer stream.Close()

for stream.Next() {
    // print text deltas, or call message.Accumulate(stream.Current())
}
if err := stream.Err(); err != nil {
    log.Fatal(err)
}
```

Here `params` is the request's `anthropic.MessageNewParams`. What the loop does with each event doesn't change the position of the deferred call, so the signage tool adds the same line to both functions.